An Owner (a member with the Owner or Primary Owner role) who wants to attach a private Model Context Protocol (MCP) server to claude.ai may find no setting that enables it, because nobody inside the organization can switch the feature on. The organization has to be on Claude Enterprise, it has to request access from its Anthropic account team and include its organization ID, and it can't be under a compliance configuration that rules the feature out, such as HIPAA. That feature is MCP tunnels, and no other claude.ai plan offers it.